A real estate portal asks Claude to look at listing photos and label the rooms. Each call includes an image, a tool definition for recording the labels, and a long block of cached instructions. The developer has a backlog of old listings to work through cheaply, but she assumes any bulk option accepts plain text only, so she has been looping over individual calls.

The assumption is wrong. The Claude Message Batches API processes Messages API requests asynchronously at 50% of standard prices, and most Messages API features work inside it, including vision, tools and caching. Her photo-labeling requests can go into a batch with all three.

"Most" has exceptions: a batch request can't set `stream`, `speed`, `fallbacks` or `max_tokens: 0`, and it can't use async tools. In the Anthropic Go SDK, each request's settings go in an `anthropic.MessageBatchNewParamsRequestParams`.